After wrapping a Claude call in a named step, the developer of a C# wedding seating planner runs it and reads the console. Records of the Claude request are printed, but the step he named is nowhere to be seen.

His OpenTelemetry tracer provider, the object that collects spans (trace records), was subscribed only to the Anthropic C# SDK's source. When an application creates spans from its own `ActivitySource`, that source's name has to be added with `AddSource` too, alongside `com.anthropic.sdk.csharp*`. The string matches the one given to the `ActivitySource` constructor.

```csharp
using var tracerProvider = Sdk.CreateTracerProviderBuilder()
    .AddSource("com.anthropic.sdk.csharp*")
    .AddSource("MyService")
    .AddConsoleExporter()
    .Build();

AnthropicClient client = new();
var source = new ActivitySource("MyService");

using (source.StartActivity("arrange_tables"))
{
    var message = await client.Messages.Create(parameters);
}
```

His `arrange_tables` span then contains the SDK span, which in turn contains the Claude API span.